A freelance qualitative researcher spends most of an afternoon on every conversation she records, between getting ready and working through the notes. She asks whether speeding that up means covering less ground. Anthropic's case study on Audience Strategies reports gains in both speed and coverage. Using Claude, that company cut interview preparation and analysis from 2 hours to 25 minutes per interview. Its "State of Electronic Music" report, an annual study of the UK's electronic music sector produced with the Night Time Industries Association, also covered 30% more topics than previous reports. On the analysis side, the team put transcripts into Claude projects and used a series of prompts to obtain summaries, categorized insights, quotes and themes. The numbers describe what Audience Strategies achieved, as stated in the case study.